**Q: I figured Esc would drop my highlighted text in Claude Code, but it interrupted Claude and the highlight stayed. Which keys actually clear a selection?**

`Esc` keeps it. In the normal prompt view of Claude Code's fullscreen rendering (research preview), `Esc` performs its usual action, such as interrupting the running response or dismissing an open dialog, and the selection stays highlighted.

The selection also survives `PgUp`, `PgDn`, `Ctrl+Home`, and `Ctrl+End`, plus an arrow, `Home`, or `End` key combined with `Shift`, `Alt` or `Option`, or `Cmd`, `Win`, or `Super`.

Every other key clears it, including plain arrow keys, `Enter`, and typed characters. The one override is a key you bind to the `selection:clear` action, which clears the selection even if that key would otherwise keep it.